**Q: Half the time a new development doesn't alter anything on materiality. Can I just ignore the question when `/matter-update` in the litigation-legal plugin asks it?**

No. The `/matter-update` skill in Anthropic's litigation-legal plugin, which logs dated events to a matter's history file, accepts `no change` as an answer to its materiality check, but that answer must be explicit. Silence does not count as `no change`. Whichever answer you give is captured in the history entry on two lines:

```markdown
**Materiality check:** [no change / changed from X to Y]
**Reasoning:** [one sentence]
```

The first line records either that the classification stayed the same or the old and new values. The second gives the reason in one sentence.